**Q: I heard the integration-management skill assigns earn-out milestones to finance rather than legal. Is that true, and which other dates does it pull?**

That is true. In the corporate-legal plugin of Anthropic's claude-for-legal repository, the integration-management skill has Claude add any earn-out measurement and payment dates from the purchase agreement to `pa_dates.earnout_milestones`, with the owner always set to "finance":

```yaml
earnout_milestones:
  - description: "[milestone]"
    measurement_date: "[YYYY-MM-DD]"
    payment_date: "[YYYY-MM-DD]"
    owner: "finance"   # always finance — legal tracks date only
```

During the same `--init` run, Claude also extracts the Required Consents deadline and the escrow release date or dates from the agreement, along with the rep and warranty survival periods.